**How does the Law Student plugin divide up the weeks before my exam if I have plenty of time?**

When the exam is 4 or more weeks away, the study-plan skill in Anthropic's claude-for-legal repository uses normal mode and splits the weeks into three phases. The learning phase takes the first ~60% of the time, the drilling phase the next ~30%, and the review phase the last ~10%. These shares are approximate. The skill's sample plan, for a bar exam on 2026-07-28 that is 12 weeks out, runs learning from 2026-05-08 to 2026-06-20, drilling from 2026-06-21 to 2026-07-18, and review from 2026-07-19 to 2026-07-27.